Priya runs IT for a logistics company preparing to roll out Claude Cowork, Claude's feature for delegating multi-step knowledge work, on a Claude Enterprise plan. She synced the operations department from the company directory, saw no error message, and still has dispatchers saying they have no account.

Seat allocation is the first thing to check. SCIM, the automated provisioning route for user accounts, is limited by the number of seats the organization holds. If SCIM tries to provision more users than there are seats, provisioning fails silently and reports nothing. Priya assumed seats didn't matter because her organization pays by usage, but seat count gates provisioning even on consumption-based billing.

She should count everyone she intends to provision via SCIM and confirm that the seat allocation covers all of them. That check belongs in the planning stage of a Claude Cowork rollout, before any provisioning runs.